`limit` is an optional numeric query parameter of List User Profiles (`GET /v1/user_profiles`), a beta endpoint of the Claude API. It sets the maximum number of user profiles in one response. Valid values run from 1 to 100, and the default is 20. It is a ceiling: with the `enforcement_status[]` filter set, a page may hold fewer profiles even though more pages follow.

```
GET /v1/user_profiles?limit=50
```